The thesis-tracker skill in Anthropic's anthropics/financial-services repository lays out its workflow in five numbered steps. Step 1 defines a new investment thesis or loads an existing one. Step 2 is the update log, Step 3 is the thesis scorecard, and Step 4 is the catalyst calendar of upcoming events. Step 5 is the output, a summary of the thesis.